Turning off versioning, or removing one statement from the bucket policy, ends the protection on `slab/` object versions in an Amazon S3 bucket used for customer-owned storage in the Enterprise Frontier Safeguards (EFS) beta. Anthropic's roles can't make either change, and they can't edit the lifecycle rules. With versioning on and the statement in place, nothing except the lifecycle rules can permanently delete those versions. The statement to keep is `NobodyHardDeletesSlabVersions`.